A ski resort's concierge bot builds its prompt from parts on different clocks: trail maps that change each season, a snow report that changes each morning, and the guest's live question. The developer wants to decide precisely where reusable content ends.

Explicit cache breakpoints, part of prompt caching on the Claude Messages API, fit this. Instead of one top-level field as in automatic caching, `cache_control` goes directly on individual content blocks. That gives more control, which helps when sections change at different frequencies or when exactly what gets cached matters.

```json
"system": [
  {"type": "text", "text": "Trail maps...", "cache_control": {"type": "ephemeral"}},
  {"type": "text", "text": "Today's snow report...", "cache_control": {"type": "ephemeral"}}
]
```

Each marker caches the prefix up to and including its block, so the steadier content goes first, and a new snow report leaves the trail-map prefix unchanged. A request has 4 breakpoint slots.